Nightly quality tests at a screenplay-formatting company borrow whichever Claude API workspace is handy, usually the one that carries requests from qualifying studios.

Those tests need their own home. A platform that offers zero data retention (ZDR) splits end-customer (client) traffic into eligible and ineligible groups, and keeps its own usage apart from both. The third container is a workspace, account, project or subscription, whichever unit the company's platform uses; on the Claude API it's a workspace.

The advice changes if the company plans to adopt Enterprise Frontier Safeguards. It then uses a separate organization for its own usage instead, so that the traffic moves only once. That organization's setup is planned with the Anthropic account team before it is created, because a new organization might start without Legacy ZDR.